**Q: `claude mcp add` printed "Added". So my MCP server works?**

Not necessarily. "Added" means Claude Code saved the command that starts the server, without running it. To check the connection, run:

```bash
claude mcp list
```

It tries to connect to every MCP server and shows `✔ Connected` or `✘ Failed to connect` for each. The start command has to work wherever Claude Code runs it. At user scope, it runs in each project you open, so give the full path to the server's file. At project scope, it runs on each teammate's computer, so use a relative path and start `claude` in the repository's root folder. If the server fails, run its start command yourself to see the real error.